Someone supervising an agent live benefits from three things: a line up front about the plan, short updates during the work, and a final recap that covers what was found, what was done, and what comes next without needing earlier messages. Asking Claude Fable 5.2 for these in the system prompt is called signaling intent. Anthropic's coding tasks showed a message ahead of the first tool call in all runs, with about 20 percent more output tokens per task as the cost.